A budget-conscious freelancer watches his tau2-bench sweep get cut off partway through. Some configurations finished and others were half done, and he does not want to pay again for the finished ones.

The eval-audit-and-sweep skill in Anthropic's "Picking the Right Model" workshop plans for this. Since the Bash tool enforces a hard 10-minute timeout even on background tasks, the skill requires the sweep runner to be resumable, and the fix for a timeout is just to relaunch it. The rule that makes this work concerns cells, each one a combination of model, thinking and effort. A cell counts as "done" only when its results file contains the expected number of simulations. On relaunch, the runner skips finished cells, reruns partial ones, and picks up where it left off without re-paying for completed work.